# The message structure of a multi-tool conversation in the Claude API

An assistant message from the Claude API can be made of more than one block. Two block types matter in tool use. A TextBlock holds explanatory text, and a ToolUseBlock asks the application to call a tool, meaning a function that the application has made available to Claude. Both can appear in the same message, so an explanation and a tool request arrive together.

Across a conversation that uses several tools, the history takes a regular shape. It opens with the user message that states the request. An assistant message follows with text and tool use blocks. Tool result messages carry the output of the tools, and follow-up assistant messages continue from there.

The Python reminder system in the Claude Academy course "Building with the Claude API" illustrates this shape. A user asked for a doctor's appointment reminder 177 days after January 1, 2050. In the course's run, Claude first described what it needed to do and then made its tool calls one after the other. A call to `add_duration_to_datetime` established June 27, 2050 as the target date, and a call to `set_reminder` set the reminder for 2050-06-27T00:00:00. Each assistant message in that output paired a TextBlock with a ToolUseBlock.

Once an application has a conversation loop and tool-handling logic for this flow, further tools fit into it modularly. A new tool integrates with the existing flow, and the assistant gains a capability while the surrounding code keeps its structure.